To see when a Claude Tag Bundle credential was last used, read the credential and check its usage timestamp, keeping in mind that the time shown may trail the latest use. Before a credential's first use there is no time to show, so the value is `null`. The field is `last_used_at`, returned by the beta Claude Tag API for Claude Enterprise organizations.